Lena administers accounts for a small engineering team. A developer has asked her to "get whatever logins we need" before he tries a notebook that answers questions from news articles stored in MongoDB, and she would like to collect them in one pass.

The notebook in question is the Claude Cookbook tutorial "How to build a RAG system using Claude and MongoDB", published March 6, 2024, which builds a retrieval-augmented chatbot in Python. It lists three credentials as requirements:

- a Claude API key
- a VoyageAI API key
- a Hugging Face access token

Each one matches a service that the tutorial uses. Claude models generate the responses, VoyageAI supplies the embedding models, and the Hugging Face token authorizes downloading the Parquet files of the tech news dataset. Lena can have all three ready before her colleague opens the notebook.